**Save on the Data retention page and Anthropic Human Review**

**Save**, clicked in the Claude Console for a workspace with an Enterprise Frontier Safeguards (EFS, beta) Google Cloud Storage bucket selected, turns Anthropic Human Review off. The change can take up to 2 hours. To verify it, open the workspace's side panel on the Workspaces page and check that **Case review by** reads **My organization**. If not, click **Save** on the Data retention page again, even with nothing changed. When that is impossible or has no effect, contact your Anthropic account team before sending real traffic.